**Hi! Quick sanity check: `iq_comment:read:admin` is labelled "Manage all comments information", so I can post and delete Zoom IQ comments with it, yes?**

No, the label is broader than its API list. In the Zoom plugin's classic OAuth scopes reference (anthropics/knowledge-work-plugins), `iq_comment:read:admin` and `iq_comment:read` list only Get conversation comments, along with its [Deprecated] version.

Posting and deleting come under `iq_comment:write` and `iq_comment:write:admin`. Each of those lists four operations: Get conversation comments, Add new comments to the conversation, Edit conversation comment and Delete conversation's comment. All four appear in both a current and a [Deprecated] version. Since the write scopes list the get call too, reading comments is covered by them as well.